A publicly available employee count, cited with its source, is enough for Finance's part, and revenue, valuation or funding raised would serve equally, as one figure is the minimum. Legal's list is longer: majority owner and any ownership record, registration country, number and date, plus legal name and addresses. The applicant depends on other teams for most answers and should ask well ahead. These details feed the application from a vendor's link, where a company using Claude requests zero data retention or Enterprise Frontier Safeguards (beta) from Anthropic.